**Terminology question: what does "prefill" mean on the Claude API, and was it ever compatible with tools?**

Prefilling means supplying the opening of Claude's response yourself so that the reply continues from your text. As for tools, Anthropic announced on January 15, 2025, that developers could now prefill Claude's response when using tools. That date marks when the combination became possible in the Claude API.

Material written before January 15, 2025, that treats prefill and tool use as incompatible predates the change. The announcement named no particular models and reflects the API as of early 2025, so confirm prefill support for the specific model you plan to call before depending on it.